**Different wording for non-admins in a disabled Claude Tag channel**

Someone without the Slack workspace admin role who messages Claude in a switched-off channel may see advice to ask their Claude workspace owner, along with a link to the Claude Tag product page. That person doesn't get a link to admin settings. The variation doesn't signal a separate error. Claude Tag adjusts the later part of the message to the sender and keeps just the opening sentence constant, so the text to match when identifying the problem is "Claude is disabled in this channel."